# Checklist: before an admin turns on the IP allowlist

An organization's IP allowlist blocks requests from addresses that aren't listed. The Claude Admin API can read and replace the list (beta, header `anthropic-beta: admin-ip-allowlist-2026-10-22`), but only someone who manages the allowlist, such as an admin or owner, can switch it on, in the settings of the Claude Console or claude.ai.

**Before switching on**

- [ ] **Read every range** with `GET /v1/organizations/ip_allowlist`. With the allowlist off, a stolen credential can edit the list from any address, and whatever it saved applies once someone turns the allowlist on.
- [ ] **Inventory the keys.** Keep each one in a secrets manager and delete those no longer used, including Console Admin API keys that predate your use of this API.
- [ ] **Narrow the access.** In Claude Enterprise, tools that only read the list get `read:ip_allowlist`. In a Claude Console organization, an automated job whose platform has an identity provider can use a short-lived token (WIF) and store no key.
- [ ] **Arrange a change record.** The Activity Feed of the Compliance API, if you set that API up, logs each range that a request adds or removes. A Claude Console organization without it can't tell who changed the list.

**After switching on, before the first write**

- [ ] **Check `enforcement.admin_access.type`** in the read response. `listed_addresses_only` lets admins or owners open the settings page only from a listed address. `any_address` lets them open it from anywhere, if the page is available to your organization, so try it from outside the list before counting on it.
- [ ] **Note the fallbacks.** A credential that can replace the list can repair it from an address still listed. If that and the settings page both fail, contact Anthropic support.
- [ ] **Alert on 403s** at the system that reads the Activity Feed, since a write can block it too.